The help desk at a consulting firm gets the same ticket from three people: after the move of Claude Desktop from the cloud provider to Claude Enterprise, their chats arrived but their skills and the plugins they uploaded did not. Aisha, the administrator, investigates.

Skills, and plugins that users uploaded, don't come over automatically. They migrate only after the administrator turns on the skills settings for the organization, so that is Aisha's fix.

Some skills stay behind even then. The migration skips skills that have plugin components, skills with an unreadable header, and skills over about 10 MB or 200 files. If one consultant's large skill is still missing after the settings are on, Aisha can check it against those limits. Skills that are uploaded go to the user's Claude account.